One slow tool call can leave a Claude Managed Agents agent unable to do anything else, including replying to the person it is chatting with, until the result comes back. The feature that addresses this is async tools, which lets the agent move on and handle messages while calls remain open. Before enabling it, plan for a client that answers calls differently, and allow for possible increases in runtime and token cost.